PR Steward, a beta agent in Anthropic's Claude Ship, acts on pull request feedback from three places: Code Review (the Claude Ship agent that finds bugs), other review tools, and human reviewers. It also keeps pull requests up to date as the main branch changes. There are two ways for it to begin work: on its own, or only when a developer asks.